The status panel of a solar installer's quoting agent lists pending tool calls, and some never clear, because the developer reads the same attribute from every result. In Claude Managed Agents, the field that ties a result event to its call depends on the event type. The Python reference client for async tools sessions branches on it to fill `closed`, its set of calls that have a result:

```python
if event.type == "user.custom_tool_result":
    closed.add(event.custom_tool_use_id)
elif event.type in ("agent.tool_result", "user.tool_result"):
    closed.add(event.tool_use_id)
elif event.type == "agent.mcp_tool_result":
    closed.add(event.mcp_tool_use_id)
```

Confirmations have no such split. A `user.tool_confirmation`, which allows or denies a call, always names it in `tool_use_id`, whether the call arrived as `agent.tool_use`, `agent.mcp_tool_use` or `agent.custom_tool_use`:

```python
{"type": "user.tool_confirmation", "tool_use_id": call.id, "result": "allow"}
```